Whether Claude gets read-only or read-write access to a ShipHero account is the user's choice, and it is made during authorization. The process involves signing in with ShipHero credentials and selecting one of those two levels. This is how a user authorizes ShipHero MCP, the Claude marketplace plugin for managing ShipHero operations from Claude.